`created_at` and `updated_at` are the two timestamp attributes on each item of the `anthropic_beta_rbac_groups` data source in the Anthropic Terraform provider, which is in public beta. Both are read-only and of type String, and each holds an RFC 3339 timestamp. `created_at` gives the time when the RBAC (role-based access control) Group was created, while `updated_at` gives the time when it was last updated.